**How to change the effort a role's new conversations start at**

When members of a custom role in a Claude Enterprise organization should start new conversations at a different effort level, edit that role or make a new one. In the role's Models tab, first choose a model under Default model, then select an option in the effort level dropdown list found under the same heading. Finish by clicking "Save changes." These steps set the role's default effort level, which covers new conversations on its default model for members whose role is "Custom."